**Code review tomorrow on our receiver for Anthropic organization webhooks. What order should the steps inside the handler run in?**

Check the handler against four rules for organization webhooks, a beta feature of the Claude API that posts events about your organization to a URL you register:

1. Verify the delivery's signature with the endpoint's signing secret before you trust anything in the event.
2. Deduplicate on the event `id`, since one event can be delivered more than once.
3. Send back any `2xx` status within 5 seconds.
4. Start slow work only after that response has gone out.

The last two rules are linked. Anthropic treats any other response, or no response in time, as a failed attempt, so long-running processing placed ahead of the reply puts the delivery at risk.